**Q: I exported the OpenTelemetry environment variables for the Anthropic SDK, but my Java client acts as if they aren't there. I build it with `AnthropicOkHttpClient.builder()` and set things by hand. I assumed every client picks up the environment?**

It doesn't. An Anthropic Java SDK client reads the OpenTelemetry environment variables only when it is built with `fromEnv()`. A builder chain that never calls `fromEnv()` leaves them unread.

Either of these forms reads them:

```java
var client = AnthropicOkHttpClient.fromEnv();

var builtClient = AnthropicOkHttpClient.builder().fromEnv().build();
```

If you then customize tracing through the builder's `.openTelemetry(...)` method, start from `OpenTelemetryOptions.fromEnv()` so that you keep the options that `fromEnv()` read.